**`organization_service`, `rbac_group` and `seat_tier`**

`organization_service`, `rbac_group` and `seat_tier` are three variants of `items.scope` and `items.source` in the Anthropic Terraform provider's `anthropic_beta_effective_spend_limits` data source. Each one has a single read-only string. For `organization_service` the string is `service`, for `rbac_group` it is `rbac_group_id`, and for `seat_tier` it repeats the variant's name, `seat_tier`. Both blocks use these attribute names.

```text
items.scope.organization_service.service
items.scope.rbac_group.rbac_group_id
items.scope.seat_tier.seat_tier
```